`ref: main` on `actions/checkout@v5` makes a GitHub Actions job fetch the tip of `main`. In a workflow that runs the `ant` CLI's `ant apply` for Claude API resources, this gives a queued run the `claude-lock.json` lockfile that the previous run committed. A companion setting on the push trigger, `paths-ignore: [claude-lock.json]`, keeps that lockfile commit from starting the workflow over.

```yaml
on:
  push:
    branches: [main]
    paths-ignore: [claude-lock.json]
# in the job's steps:
      - uses: actions/checkout@v5
        with:
          ref: main
```